**List API Keys endpoint in the Claude API**

`GET /v1/organizations/api_keys` is the List API Keys endpoint of the Claude API. Its full URL is `https://api.anthropic.com/v1/organizations/api_keys`. A call returns the organization's API keys as a paginated list: the keys arrive in a `data` array, and cursor fields in the same response lead to further pages. All of its query parameters are optional. Admin API keys appear in the results only when the request asks for them.

```bash
curl https://api.anthropic.com/v1/organizations/api_keys \
    -H 'anthropic-version: 2026-10-21' \
    -H "Authorization: Bearer $ANTHROPIC_API_KEY"
```